A university IT group deploys everything as plain manifests through Kustomize or `kubectl`, with no Helm releases and no Argo CD. It wants to connect a course-catalog MCP server to Claude Enterprise without changing that practice.

The MCP tunnel stack supports this. The engineer renders the chart to `rendered.yaml` with `helm template`, reviews it, and applies it with Kustomize or directly, then checks the rollout:

```bash
kubectl apply -f rendered.yaml
kubectl -n mcp-tunnel rollout status deployment/mcp-tunnel
```

This path has a condition: `kubectl apply` and Kustomize need the **Your own server certificate** option. The group creates a dedicated certificate authority and issues the proxy's server certificate itself. Since that deployment runs no setup component and no renewal job, the group also renews the certificate before it expires.